**Q: I put `CLAUDE_CODE_EXPERIMENTAL_AGENT_TEAMS` at `0` in my user `settings.json`, but Claude Code still spawns teammates. Is my shell export winning?**

The shell export isn't the cause, because `0` in your user `settings.json` overrides it. Another settings source is the place to look for whatever keeps the experimental agent teams feature enabled.

Project settings, local settings, and a `--settings` payload all apply after user settings. An `env` entry that sets the variable to `1` in any of them wins over your `0`, so inspect each one. Managed settings apply after every other source. If your organization enables agent teams there, ask your administrator to change the managed value.